Somewhere among four cooperating agents in a ski-resort operations tool, the morning snow report has stalled. The session-wide status does not reveal which agent stopped or who was last in touch with it.

Multiagent sessions in Claude Managed Agents report activity per thread. Status transitions arrive as `session.thread_status_running`, `session.thread_status_idle`, `session.thread_status_rescheduled` and `session.thread_status_terminated`. The idle event carries `stop_reason`, which says why that thread stopped.

Messages between threads have their own pair of events. `agent.thread_message_sent` carries `to_session_thread_id`, and `agent.thread_message_received` carries `from_session_thread_id`. Following those ids shows who handed work to whom before the stall.

Thread status events are mostly seen in multiagent sessions, with one exception: the primary thread of a single-agent session also emits `session.thread_status_idle` when it pauses at a session budget.